The `skill_id` path parameter of the Claude API's Download Skill Version Content endpoint (beta, `GET /v1/skills/{skill_id}/versions/{version}/content`) is a string holding the unique identifier of the skill. It tells the API whose version content to return as a zip archive. One caveat applies: the format and length of these IDs may change over time.